Before quoting Anthropic's language scores in a sales deck, a developer of a museum-ticketing voice kiosk wants to know whether they describe her own setup. The kiosk runs Claude Sonnet 5.6 with different thinking and effort settings from those in the published test, and a client has asked whether hard questions were dropped from the results.

Claude's published Global-MMLU multilingual scores share one test condition: all of them use adaptive thinking at the `max` effort level. They describe that configuration, so she should state it beside any figure she quotes and test her kiosk's own settings in the languages it serves.

Some questions were left out. The scores exclude questions that safety classifiers blocked or that went unanswered. For each published score, at most 1.7 percent of the questions are excluded.